**Which folder should a plugin's `path` point to?**

*My Claude Agent SDK plugin won't load. I set `path` to `./my-plugin/skills`, since that's where the actual skills are. What's off?*

You've gone one level too deep. The `path` has to name the plugin's root directory, meaning the folder that contains `skills/`, `agents/`, `hooks/`, `commands/` or `.claude-plugin/`. In your layout, that folder is `my-plugin` itself:

```typescript
plugins: [{ type: "local", path: "./my-plugin" }];
```

Pointing at `./my-plugin/.claude-plugin` would be wrong for the same reason: the SDK wants the parent of that directory. Whenever a plugin is absent from the `plugins` list in the session's init message, read that message's `plugin_errors` field for the reason, and then make the path your first check.